Doctolib, a European healthcare platform company, first brought in Claude Code to take repeatable work off its engineers. Anthropic's case study names the work in question: documentation, tests, pull request reviews and technical debt. Jean-Claude Kuo, Staff Product Manager at Doctolib, described the situation this way: "Engineers were spending valuable time on repeatable tasks instead of solving complex healthcare challenges."